**Finding out whether video, audio and screen share will work in Component View**

An app that embeds a Zoom meeting can learn separately whether the browser supports video, audio and screen share. With Component View of the Zoom Meeting SDK for Web (the SDK's other view is Client View), the answers are in `requirements.video`, `requirements.audio` and `requirements.screen`. All three come from a single call, `checkSystemRequirements()` on `client`, as the partner-built Zoom plugin for Claude shows in its browser-support reference.

```javascript
const requirements = client.checkSystemRequirements();
console.log('Video supported:', requirements.video);
console.log('Audio supported:', requirements.audio);
console.log('Screen share supported:', requirements.screen);
```